An edit-then-run loop needs one capability for changing source text and another for executing the result. In the Claude API, the executing half comes from the bash tool, through which Claude names the command that the application runs on the edited file. The changing half, which includes viewing files and modifying them for debugging, fixes and improvements, is supplied by a companion that pairs well with it: the text editor tool.